**Q: Some plugins show up in our Claude Code OpenTelemetry data with their real names, but the ones from our company's own marketplace don't. Surely our own plugins should be named?**

By default they aren't. Claude Code reports plugin name and marketplace name verbatim for plugins from official-tier marketplaces. For any other plugin that isn't built in, the plugin and skill events redact or omit `plugin.name` and `marketplace.name`, and your organization's own marketplace is treated the same way as other non-official ones.

To see real names on some of those events, set `OTEL_LOG_TOOL_DETAILS` to `1` on the machines that export the telemetry.